Claude-issued auth is a beta identity source for Enterprise-managed auth, the feature on Claude's Team and Enterprise plans that lets admins provision connector access centrally. It works by having Claude send a signed assertion to the connector under an issuer URL that is unique to the organization. The connected service uses that URL to confirm that Claude signed the sign-in for a current member of the organization. For that reason, the service has to list the URL as a trusted issuer.